**Fetch one service account's workspace membership in the Claude API: which route?**

Use Get Service Account Workspace Member, from the Claude API's beta organization API:

```
GET /v1/organizations/workspaces/{workspace_id}/service_accounts/{service_account_id}
```

Two identifiers go into the path. `{workspace_id}` names the workspace, and `{service_account_id}` names the service account whose membership you want. Without that last segment, the same GET would be the List endpoint instead. The call requires an OAuth access token with the `org:admin` scope, which you get from `ant auth login --scope org:admin` or a workload identity federation rule. This endpoint does not accept Admin API keys.